`client.beta().organization().workspaces().rate_limits()` is the beta resource in the Anthropic Rust SDK for the rate limits of a single workspace. It has two methods. `list(RateLimitListParams)` sends `GET /v1/organizations/workspaces/{workspace_id}/rate_limits`, and awaiting it returns `Page<BetaWorkspaceRateLimit>`. `update(RateLimitUpdateParams)` sends `POST /v1/organizations/workspaces/{workspace_id}/rate_limits/{rate_limit_id}`, and awaiting it returns one `BetaWorkspaceRateLimit`. In the code below, `client` is the SDK client.

```rust
// list_params: RateLimitListParams -> Page<BetaWorkspaceRateLimit>
client.beta().organization().workspaces().rate_limits().list(list_params).await
```